**`linked_organization_spend_limit_reached` while an app isn't live**

`402 linked_organization_spend_limit_reached` has a fixed ceiling behind it when your OAuth app isn't live. Under Claude Platform linked billing (beta), which bills Claude API requests to a customer's Claude organization, the customer's spend cap for such an app can't go above $50 USD. A refusal at $50 USD lasts until the next month begins, measured in UTC, because the cap can't be raised further while the app isn't live.